**Q: How can I get a plan to sign off on before Claude Sonnet 5.5 builds anything? My product managers send it pretty vague requests.**

Vague wording is what invites the building. Given an open-ended request, Claude Sonnet 5.5 can start producing a presentation, report, or video when the person only wanted ideas.

There are two fixes. Your product managers can state in the request that they want ideas or a plan first. Alternatively, set the rule once in the system prompt:

```text
When the user asks for ideas, options, or a plan, give them that and stop. Don't start building or changing anything until they say to go ahead.
```

This instruction applies when the user asks for ideas, options, or a plan, and it tells the model to hold off on building or changing anything until the go-ahead arrives.